Two lawyers compare notes on setting up Anthropic's AI Governance plugin. One has an old AI risk write-up she likes and wants future ones to match it. The other has never written one and worries he cannot finish setup.

Both cases are covered by "Impact assessment house style", a section of the practice profile that the cold-start-interview skill writes in the `ai-governance-legal` plugin (claude-for-legal repository). It records the trigger for an AI impact assessment (such as a new AI feature, vendor or use case), the format, the depth, and who signs off, whether legal alone or a review committee. It also lists a section-by-section template structure.

For the first lawyer, that structure is extracted from her prior assessment, the seed document. The second gets a baseline structure, marked with the note "Baseline structure. Update after completing first assessment."